**One five-part outline for two curriculum paths**

Whether or not a teacher appears to use Illustrative Mathematics (IM), a math lesson plan is meant to have the same five parts. It opens with At a glance, moves to Learning goal, then Vocabulary & anticipated challenges, then Lesson sequence, and closes with If you adapt this lesson. This shared outline for the IM-confirmed and not-IM-confirmed paths comes from the math reference file of the `k12-lesson-plan-creation` skill, published in Anthropic's k12-teacher-skills GitHub repository.